The `brief-section-drafter` skill in the litigation-legal plugin of Anthropic's claude-for-legal repository says that PD 57AC applies when the user's jurisdiction includes England & Wales and the request is a trial witness statement for the Business & Property Courts or any CPR-governed proceeding. By the skill's account, such a statement must be in the witness's own words, must not contain argument, must identify the documents the witness used to refresh their memory, and must carry the required confirmation of compliance and the legal representative's certificate.